**Making interim policy updates formal**

A nonprofit that has drafted its AI usage policy with Claude may want more than an informal understanding that the rules get revised when circumstances change. The draft includes an annual review schedule, and updates in between are prompted by triggers such as new AI tools or changed regulations. To turn that practice into a formal part of the document, the user continues the conversation with Claude and, as Claude Academy's "Generate an AI policy" use case suggests, asks for a "Policy Amendment Process" section.